Scribe MCP, according to its Claude marketplace listing, securely gives Claude "a structured record of how your team's work actually gets done, built from real work rather than documentation." The listing presents this record as the information that AI programs are missing. That characterization is the listing's own claim about what Scribe supplies once it is connected to Claude.